**Restricting plugin marketplaces for an organization**

Administrators can restrict where people get Claude Code plugins, because managed settings control plugins as well as skills. The approach is to list the permitted marketplaces, for instance one entry with `"source": "github"` and a `repo`, and another with `"source": "url"` and a `url`. The second is written as `url` rather than `npm` because an `npm` entry matches nothing. The list goes in the `strictKnownMarketplaces` setting:

```json
"strictKnownMarketplaces": [
  {"source": "github", "repo": "acme-corp/approved-plugins"},
  {"source": "url", "url": "https://plugins.example.com/marketplace.json"}
]
```